**Two values worth recording on every refusal**

Spotting patterns in Claude API refusals takes two pieces of data per declined request: the kind of refusal and the model involved. Over time, that log points to the prompts and models responsible. The model comes from the response's `model` field. For the kind of refusal, a Go or C# service reads `StopDetails.Category` and a Java or PHP service reads `stopDetails.category`, which are those SDKs' names for the API field `stop_details.category`.